**What's a "Covered Model," and why do I see 30 days mentioned next to it?**

Covered Models are the models on the Claude API that require 30-day data retention unless your organization qualifies to use them with zero data retention. They are the exception to Anthropic's default of not retaining conversation content, meaning your prompts and Claude's outputs.

They are also listed among the things that legacy zero data retention (Legacy ZDR) does not cover. Legacy ZDR is the arrangement in which Anthropic doesn't store prompts or responses at rest after the response is returned, except to comply with law or combat misuse. Each Covered Model has its own Legacy ZDR rule, so check Anthropic's model-specific data retention requirements for the exact model you plan to call.